Because the log of a failed migration doesn't last, it has to be caught while Helm is still waiting on the old server chart in a Kubernetes rollback of self-hosted Claude Managed Agents. That is the reason for working in two terminals. An operator who is too late runs the server's `helm upgrade` once more. One who sees the new release's number after `binary:`, in place of the old release's, repeats the log command, where `$server` is the name of the server Deployment:

```bash
kubectl -n cma-server logs job/$server-migrate
```